**Q: I've done government contracting analysis for years and mostly need market size estimates, forecasts and recompete tracking. Which GovTribe skill in Claude covers that, and where does it stop?**

`govtribe-market-intelligence` covers it. The GovTribe plugin's listing in the Claude marketplace says to use this skill when the user needs GovCon (government contracting) market sizing, buyer or vendor analysis, forecasts, recompetes or recurring intelligence.

Its stated boundary is "Do not use for pursuit-specific capture or proposal drafting." Once the question narrows from the market to a particular pursuit, such as a bid/no-bid recommendation, the matching skill is `govtribe-capture-workflows`. Annotated outlines, proposal workbooks and draft responses are the job of `govtribe-proposal-workflows`.